`max_tokens` as a `stop_reason` means the response may contain a tool call that was cut short. A loop for async tools on the Claude Messages API, where slow tools are answered as running and finish later, continues only on `tool_use` or `end_turn`. On any other value, it stops and doesn't append that response to `messages`. A response with empty `content` is kept out of `messages` as well.

```python
if response.stop_reason not in ("tool_use", "end_turn"):
    print(f"Claude stopped early: {response.stop_reason}")
    return  # the response is not added to messages
```